**Which Claude model names can replace an OpenAI model name?**

Filling in `model` for an OpenAI SDK request aimed at Claude means choosing from a defined list. The Haiku choices are `claude-haiku-5-5` and `claude-haiku-4-5-20251001`. For Sonnet, there are `claude-sonnet-5-6`, `claude-sonnet-5-5`, `claude-sonnet-5`, and `claude-sonnet-4-6`. Opus offers `claude-opus-5-6`, `claude-opus-5-5`, `claude-opus-5`, `claude-opus-4-8`, `claude-opus-4-7`, `claude-opus-4-6`, and `claude-opus-4-5-20251101`. Fable covers `claude-fable-5-2`, `claude-fable-5-1`, and `claude-fable-5`, while Mythos covers `claude-mythos-5-2`, `claude-mythos-5-1`, `claude-mythos-5`, and `claude-mythos-preview`. Together these are the supported models of the Claude API's OpenAI SDK compatibility layer.